Three runtime mistakes in C++/CLI wrappers each produce a recognizable exception, according to the partner-built Zoom plugin's Video SDK Windows guide. An x86/x64 mismatch, fixed by setting the Platform Target to match the native SDK, throws `BadImageFormatException`. Using the wrapper after Dispose, guarded against by checking the `m_disposed` flag, throws `ObjectDisposedException`. A managed object moved by the garbage collector, prevented by holding it with `gcroot<T^>` in the native handler, causes `AccessViolationException` in a callback.